**Q: I thought the self-hosted Agent Proxy was purely an infrastructure job. Why is a teammate telling me we need Claude Tag?**

Your teammate is correct. The Claude Code self-hosted Agent Proxy (public beta) requires Claude Tag to be set up and turned on so that the **Bundles** tab appears. You also need an Owner or a Claude Tag admin, since those are the people who save bundles.

Claude Tag bundles allow the hosts that sessions need. In a finished setup, the bundles apply to your runners' sessions and allow each host those sessions call, with a credential attached wherever a host needs a sign-in. Have Claude Tag and that person ready before you set up the proxy.